**Q: Are workload authorization grants GA yet? And is the token format proprietary to Anthropic?**

They are not generally available. Workload authorization grants, the short-lived JWTs that let Claude Managed Agents obtain access tokens for an MCP server, are in beta on the Claude API, under the beta header `managed-agents-2026-04-01`. Access is granted by request: fill in the Request access form at `https://claude.com/form/workload-authorization-grants` so that you can test your server.

As for the format, it is based on a public IETF draft, the Workload Authorization Grant draft specification (`draft-carleton-workload-authz-grant`), which you can read at `https://datatracker.ietf.org/doc/draft-carleton-workload-authz-grant/`.